To have Anthropic bill your Claude Console organization for a third-party app's Claude requests, begin with the app's button for linking a Claude organization. After signing in to Claude and choosing the organization, you either enter a monthly spend limit or choose "Continue without a limit," though apps in testing must have a limit of $50 or less. An approval screen shows the app's name and asks permission to bill you, and "Link and authorize" completes it. A confirmation email usually goes to Admin and Billing members. This flow, open to those two roles, enables linked billing, a beta feature.